Nora's Claude Code mod puts a dark starry picture behind her conversation in the Desktop app's Code tab when she runs a command. Each time she reloads the mod or returns with `--resume`, the picture is gone and she has to run the command again.

A backdrop survives neither a reload of the mod nor `--resume`. The fix is to set it in the mod's `session.start` hook, which runs as the session starts:

```javascript
on('session.start', async ($, e, next) => {
  await $.theme.set({ backdrop: { scene: 'night-sky' }, overrideColorScheme: 'dark' })
  return next(e)
})
```

Here `scene` is a name Nora picks for a backdrop that her own `ui.render` hook draws at the `Backdrop` render site. Writing the call with `scene` and a top-level `overrideColorScheme` needs Claude Code v2.1.323 or later. The terminal doesn't draw backdrops.